A tech lead named Ingrid kept a shell alias for opening the screen where she hands out parallel coding jobs to Claude Code. The alias asked for the `ultracode` effort value, yet the value seemed to have no effect, and no error ever appeared to explain why.

Her alias launched agent view, the research-preview screen in Claude Code that dispatches and tracks background sessions, which are full conversations that run without a terminal attached. Versions before v2.1.210 silently dropped `ultracode` when it was passed to the `--effort` flag of `claude agents`. Claude Code v2.1.210 began accepting it. The alias itself was correct, and the fix was to run it on a version that included the change:

```bash
claude agents --effort ultracode
```